# Troubleshooting: Claude Tag stopped working because of spend or limits

These entries cover cases where Claude Tag, Claude in a Slack workspace, stops for reasons of usage.

**We set a spend limit on our Team plan, and Claude still doesn't respond in channels.**
A spend limit only caps how much of the organization's usage balance Claude Tag can draw in a billing period. It adds no funds. On a Team plan, fund the usage balance first, or Claude won't respond in channels whatever the limit is. Limits are set at `claude.ai/admin-settings/usage/claude-tag`, which is separate from the main Claude Tag settings page.

**Claude declined a request.**
Work that would exceed a spend limit is declined instead of being silently cut short. The blocked user can ask their admin for more usage from within Slack. The admin's notification says whether the usage balance or the limit caused the block, which shows what to change.

**A member's DM got a prompt to connect a Claude account.**
One cause is that the member has no connected account and has reached a limit on organization-billed DMs: 7 days, $50 (or the **Default spend limit** when lower), or 50 sessions. Once they connect, their DMs run on their own Claude account and bill to their own seat. The same prompt appears when an admin has turned on the restriction toggle or turned off the workspace's switch.

**That member's usage went slightly over the cap.**
Claude checks these DM limits when a message arrives. A task already running when the limit is reached can finish beyond it.

**The member's morning brief stopped.**
A member without an account who reaches a limit gets "Your daily briefs are paused. Connect your Claude account to keep them going."